**Finding out whether an agent picks up a skill**

To learn if an agent reaches for an Agent Skill on the right prompts, first make the skill visible to that agent. Clients handle this in different ways: a skills directory, a configuration file and a CLI flag are examples of how a skill gets registered. With the skill installed and discoverable, send each labeled test prompt to the agent and watch for an invocation. Running eval queries this way is the basic approach to testing whether a skill's `description` triggers.